**Expected a string back from Claude, got an array**

*Beginner question, sorry! My PHP call to the Claude API went through, and I assumed `$message->content` would be the reply as one string. It's an array instead. What's inside it?*

In the Anthropic PHP SDK, `$message->content` is where Claude's output lives, and it is an array of content blocks. The blocks are polymorphic, meaning one response can mix several types. Three examples are `TextBlock` for written text, `ToolUseBlock` for tool use, and `ThinkingBlock` for extended thinking. Since the types can be mixed, look at each block's `type` before reading from it:

```php
foreach ($message->content as $block) {
    if ($block->type === 'text') {
        echo $block->text;
    }
}
```

Skipping that check and reading `->text` from the first element throws when that element is not a `TextBlock`.